**Briefing in questions and answers: Sentry's plugin listing in the Claude marketplace**

*What is the Sentry plugin, and where is it listed?*
It is a debugging aid for Claude Code, listed under the name Sentry in the Claude plugin marketplace on claude.com. It includes both MCP and skill capabilities.

*How widely had it been installed?*
The install count displayed on its listing was 38,810.

*What error information does it claim to provide?*
The listing promises real-time access to the user's error data. That data is said to carry severity indicators and user impact metrics, along with direct links to the issues in Sentry.

*Does it help decide what to work on first?*
By the listing's account it does. The plugin is described as quantifying user impact and using severity to prioritize issues.

*Does it explain why errors occur?*
Root cause investigation is among the key features the listing names, and it comes with actionable fix suggestions. The same list includes pattern detection that runs automatically across error types.

*Can it fix code as well as suggest fixes?*
The listing makes that claim for one component, a skill called sentry-code-review. It says the skill "automatically analyzes and fixes detected bugs in GitHub Pull Requests." This differs from root cause investigation, whose stated output is suggestions for a fix.